# Restricted runner pools in Claude Tag Terraform configurations

The Claude Tag API is in beta and is available to Claude Enterprise organizations only. Anthropic's Terraform provider manages Slack channels and Slack workspaces in Claude Tag, and the `settings` argument of each resource includes `environment_id`. Ordinarily, leaving `environment_id` out of `settings` clears the stored value. A restricted runner pool changes that outcome.

When a channel or workspace stores a restricted pool, the configuration has to name it. The pool's ID begins with `ccpool_`, and the matching data source (`anthropic_beta_claude_tag_slack_channel` or `anthropic_beta_claude_tag_slack_workspace`) reports it in `settings.environment_id`.

```hcl
resource "anthropic_beta_claude_tag_slack_workspace" "main" {
  id = "slws_..."
  settings = {
    environment_id = "ccpool_..."
  }
}
```

The IDs above are placeholders. A real block also declares whichever of `enabled`, `instructions`, `model` and `guest_policy` it means to keep, because Terraform clears the ones that are omitted.

Any apply that would swap the pool ID for another value, or clear it, fails with `runner_pool_restricted`. The failure covers the whole resource: none of its changes are stored. A first apply gets no exemption.

The restriction can arrive from outside Terraform. Once an organization owner moves a channel or workspace onto a restricted pool, a configuration that worked before fails on each apply until `environment_id` names that pool.

One cleanup technique is affected as well. The way to empty a workspace's settings is to apply `settings = {}` and then destroy the resource. That apply can switch Claude on or off across the workspace, and on a restricted pool it fails, since an empty `settings` would clear the pool ID.